A team lead at a small agency is deciding whether to recommend a Claude Code plugin to her developers. She wants to see what it contains and how many tokens it is likely to use in each session. A colleague also plans to install another plugin that was added to its marketplace only that morning.

Claude Code 2.1.139 added a command for her question. It shows a plugin's component inventory and its projected per-session token cost:

```bash
claude plugin details <name>
```

The release also changed installation, which helps her colleague:

```bash
claude plugin install <name>@<marketplace>
```

Since 2.1.139, this command auto-refreshes the marketplace and retries before reporting a plugin as not found, so a recently added plugin can be picked up by the refresh.